Four SDK pieces go into a Python program that serves your own tools from a self-hosted sandbox in Claude Managed Agents (beta): a client, a decorator for the custom tool function, the worker, and the built-in toolset. They do not all live in the top-level package. The client `AsyncAnthropic` and the decorator `beta_async_tool` do, whereas `EnvironmentWorker` and `beta_agent_toolset_20260401` each come from a module under `anthropic.lib`:

```python
from anthropic import AsyncAnthropic, beta_async_tool
from anthropic.lib.environments import EnvironmentWorker
from anthropic.lib.tools.agent_toolset import beta_agent_toolset_20260401
```